A corporate trainer wants a recap after each Zoom session: the session's details, who attended, how people voted, what they asked, their feedback and the activity during it. Her colleague in IT needs to know which permissions to request.

Each part of that recap has its own report endpoint and its own OAuth scope (a permission string). The Zoom plugin for Claude, partner-built and kept in anthropics/knowledge-work-plugins, maps them in `granular-scopes.md`:

| Report | Scope stem |
|---|---|
| Meeting detail | `report:read:meeting` |
| Meeting participant | `report:read:list_meeting_participants` |
| Meeting poll | `report:read:list_meeting_polls` |
| Meeting Q&A | `report:read:meeting_qna` |
| Meeting survey | `report:read:meeting_survey` |
| Meeting activities | `report:read:meeting_activity_log` |

Every stem is completed with `:admin` or `:master`, as in `report:read:meeting_qna:admin`. The reference lists no bare form for any of them. Note that the activities report's scope says `meeting_activity_log`, which differs from the endpoint's wording.